A wedding-planning app gives its agent vendor bookings through an MCP server that the company operates. The developer figures the sandbox must be told to permit MCP traffic and finds `allow_mcp_servers` (Java: `allowMcpServers`; PHP: `allowMCPServers`; C#: `AllowMcpServers`; Go: `AllowMCPServers`) among the `limited` networking settings of a Claude Managed Agents (beta) cloud environment.

The setting is off by default and should stay `false`. It opens no host to sandbox code, since Managed Agents connects to MCP servers from Anthropic's servers. List the host of each MCP server you operate or trust in `allowed_hosts` instead, as this Python SDK call does:

```python
environment = client.beta.environments.create(
    name="wedding-planner",
    config={
        "type": "cloud",
        "networking": {
            "type": "limited",
            "allowed_hosts": ["mcp.example.com"],
        },
    },
)
```

Every host on that list, the MCP server's included, is also open to code in the sandbox.